Before submitting a Claude Code plugin to Anthropic's directory, you can have local validation fail on problems that would lead the directory to refuse the submission. The run then exits `1`, and its verdict line starts with `Validation failed (--profile directory`. The local checks are only a subset of what the directory runs. This behavior is switched on with `claude plugin validate --profile directory`, which needs Claude Code v2.1.305 or a later version.

```bash
claude plugin validate ./my-plugin --profile directory
```